`--sandbox` and `--no-sandbox` are not accepted by `claude remote-control`, the Claude Code command that starts the Remote Control server. They had no effect there and were removed in v2.1.300. Passing either flag after `remote-control` makes the server exit with code 1 instead of starting:

```text
Error: --sandbox is not supported by claude remote-control. The flag had no effect and was removed. To sandbox sessions, set sandbox.enabled to true in settings.
```

Remove the flag and run the command again. Check scripts and service definitions too, since a command written for an earlier version can still carry one.